**New to all this, so apologies if it's basic. My team already does its work in Google Cloud. What could we actually build with the Anthropic-managed Claude offering there?**

You could build agents. The offering's full name is Claude Models on Google Cloud (Anthropic managed), and Anthropic says it lets teams build agents that work with files, run code, use skills and handle long-running tasks. All four of those capabilities are available from the Google Cloud account your team already runs. Anthropic lays this out on its page for the November 17, 2026 webinar "Build Agents with the Claude Platform on Google Cloud," which also states that the full Claude Platform is on Google Cloud and that Anthropic operates it.